**A teammate claims that any self-hosted Claude Managed Agents deployment qualifies for Zero Data Retention. True?**

That's too broad. Claude Managed Agents, a beta feature, is not eligible for Zero Data Retention (ZDR). One exception exists: self-hosted Managed Agents under Legacy ZDR. Both conditions matter, so self-hosting without Legacy ZDR doesn't qualify. Keep in mind how sessions behave as well. They are stateful resources, and their transcripts persist until you delete them, so removing a transcript takes an action from you. Session content that reaches your own worker is a separate matter, and you control its retention there.